# Troubleshooting: an option is missing from the model menu in the Claude app

The model menu opens from the model name next to the send button and holds the model, effort (how thorough responses are) and thinking (reasoning before the reply) settings.

**I can't find the model name on my iPhone.**
Tap the message box first, and then tap the model name in it. From that list you can tap a model, open "More models" for others, or tap "Effort" to choose a level.

**There is no "Effort" entry.**
Not every model has effort levels. The selector exists for Claude Fable 5.2, Fable 5.1, Fable 5, Opus 5.5, Opus 5, Opus 4.7, Opus 4.6, Sonnet 5.5, Sonnet 5, Sonnet 4.6 and Haiku 5.5. With one of these selected, click the model name, click "Effort" and pick a level; the model's recommended level carries the label "Default."

**A model or effort level that I expected isn't listed.**
On an Enterprise plan, your administrator may have turned that option off for your role.

**Each new chat opens with the same model and effort level.**
An Enterprise administrator may have configured it that way. You remain free to change both inside a chat.

**I see no toggle for thinking.**
The toggle is hidden for models where thinking is always on. In the Claude app, thinking can't be switched off for Claude Fable 5.2, Claude Haiku 5.5, Claude Sonnet 5.5, Claude Opus 5.5, Claude Fable 5.1 or Claude Opus 5. If you want one of these models to think less, select a lower effort level.